`mcpPersistentAlwaysAllowEnabled`, set to `false`, was the way to keep step-by-step prompts after a Cowork change in Claude Desktop v18.35363.2 (2026-12-04). In third-party deployments where `builtinBrowserEnabled` is on, Claude no longer asked at each step on a private site that you had added to Allowed sites in Settings, in a task you attend. The `false` value had a side effect: it also ended saved approvals in Chat and Cowork.